A research director at a small brokerage has to plan an analyst's day around a company's quarterly results and wants to know how long the thinking and the charting should take once the documents are collected. The earnings update workflow in the earnings-analysis skill, part of the earnings-reviewer agent plugin in Anthropic's financial-services GitHub repository, sets a time for each. Phase 2, Analysis, spans Steps 5 through 11 and is allotted 2-3 hours. Phase 3, Chart Generation, is Step 12 alone and is allotted 1-2 hours.

Phase 2 holds seven tasks in order: beat/miss analysis, segment/geographic/product analysis, margin analysis, guidance analysis, updating the financial model, updating valuation and the price target, and assessing the impact on the rating. Adding the two phases, the director can block out three to five hours between the end of data collection and the start of report writing.